**Q: I'm new to DevExpress. I figured the devexpress-office-file-api-pdf skill is just for generating fresh PDFs, and I'd need something else to merge or sign existing ones. True?**

That belief is mistaken. The devexpress-office-file-api-pdf skill, part of the DevExpress Office & PDF File API plugin in the Claude marketplace, is for building .NET applications with the DevExpress PDF Document API. Creating PDF files is only one of six operations the listing names for that API. The full set is creating, reading, editing, merging, signing and extracting content from PDF files, all done programmatically. Merging and signing existing documents therefore fall within this skill's stated scope, and so does pulling content out of a PDF.